**Q: I'm new to all this, so forgive the basic question. Apart from invoices and orders, can the Zoho Books plugin for Claude work with things like my contacts, my items, or the users on the account?**

It has tools for all three. In the Claude marketplace, the Zoho Books plugin lists three contact tools: `get_contact`, `list_contacts` and `delete_contact`. Items also have three, namely `get_item`, `create_item` and `delete_item`. For users there are two, `get_user` and `list_users`. The groups are not symmetrical. Each has a "get" tool, but only items have a create tool, contacts and users have list tools while items do not, and users have no delete tool listed.